**Keepalive for webhook subscriptions in the MCP Events GitHub example**

Keepalive is the phase of the GitHub example in MCP SEP-3415 (Events extension, created 2026-10-05) that stops a webhook subscription from lapsing. The client SDK calls `events/subscribe` again with the same key. The server refreshes the TTL (time to live) on its stored subscription, illustrated with Redis, and returns a new `refreshBefore` along with `cursor` and `deliveryStatus`:

```
EXPIRE sub:{derivedId} {ttl}
```

If no refresh arrives, the stored key expires and the subscription is gone.